Raw JSON overrides have a blind spot on Messages requests in the Anthropic Java SDK. Handing a `JsonValue` to a builder method replaces a documented body parameter with an unsupported value, which works for a field like `stopSequences`. It fails for values that the SDK needs to read ahead of sending to the Claude API, namely `model`, `maxTokens`, and `thinking` when `thinking` is non-null. The failure shows up in the sending method, whether that is `create()` or `createStreaming()`, and the exception thrown is `AnthropicInvalidDataException`.